**Can another user's sandbox read my project on Windows?**

A sandboxed session launched by a different user of the same computer can read, but not write, a project directory that was once granted write access and whose grant still exists. Reading is shared because the sandbox account and its group exist once per machine, and it applies whether or not the directory appears in that session's lists. Writing stays separate because every such directory has a unique identifier that only sessions given it hold in their token. Anthropic Sandbox Runtime (srt) calls these directories kept roots in its alpha Windows support.